Each month the marketing director of a language school needs two things for a budget meeting: a picture of how all the school's social campaigns performed, and evidence of which network did better or worse than last time.

Two commands in the Windsor.ai for Social Ads plugin for Claude match those needs.

```
/campaign-report
/compare-channels
```

The first, `/campaign-report`, produces a campaign performance report across every connected paid social account: Meta Ads, TikTok Ads, LinkedIn Ads, Pinterest Ads and Snapchat Ads. The second, `/compare-channels`, compares spend, conversions, cost per conversion and ROAS by social ad platform for this period against the previous one. The director would run `/campaign-report` for the campaign overview, remembering that it takes in the accounts the school has connected, and `/compare-channels` to set each platform's current figures beside its earlier ones.